**Our team repo has a shared skill that I'd like to hide just through configuration. I really don't want to touch the checked-in SKILL.md. Is that possible?**

Yes. Claude Code has a `skillOverrides` setting that controls a skill's visibility from your settings rather than from the skill's own frontmatter. It is meant for exactly this situation: skills whose `SKILL.md` you'd rather not edit, such as those committed to a shared project repo.

Check where the skill comes from first, though. `skillOverrides` has no effect on skills from plugins installed from a marketplace. For those, use the `/plugin` command to manage them.